An engineering manager has a small training budget and wants a new hire to practice coordinating many agents on a realistic job. Before approving it, he asks what a full practice run would cost.

The Claude Cookbook notebook "Orchestrate subagents at scale with dynamic workflows", published July 22, 2026, fits the purpose. It triggers a Claude Code dynamic workflow (a scripted run of many subagents) from the Python Agent SDK to fact-check a draft investor update against its source documents, all of it fictional data. The notebook sets its model like this:

```python
MODEL = "claude-sonnet-5-5"
```

Running it end to end costs roughly $2 to $4 in API usage, and more if a stage fails and the run retries. The workflow run prints its cost when it finishes. It needs `claude-agent-sdk` 0.2.90 or later.